**Q: Suppose TRES Finance adds a report whose entity type doesn't map to any known GraphQL query. Which query does the report skill fall back on?**

It depends on what the report covers. Each report listed by `availableReportTypes` has an `entitiesType`, which normally decides the query that triggers the export. When that value is new or unclear, the tres-report-create skill in the TRES Finance plugin for Claude Code uses three defaults. Transaction, ledger and cost-basis reports go through `transaction`. Balance and asset reports go through `organizationBalance`. Account and metadata reports go through `internalAccount`. After choosing one, the skill has Claude run `introspect` on that query to read its exact argument names and types.